Every quarter, a calendar reminder tells Hana to renew the certificate that keeps her accounting firm's internal tools reachable from Claude. She would prefer a job that runs daily and acts only when needed.

In MCP Tunnels (private beta), `setup renew-cert` issues a new server certificate signed by the stored CA, with no API call required. It takes `--output` (`dir:/path` or `k8s-secret:NAME`, default `k8s-secret:mcp-gateway`), `--cert-duration` (default `2160h`, 90 days) and `--renew-before`, which skips renewal if the current certificate has more than that long left. Its default, `0`, always renews.

Setting `--renew-before=720h` makes the command a no-op when more than 30 days remain, which suits a schedule. On Docker Compose:

```shell
docker compose run --rm setup renew-cert \
  --output=dir:/data --renew-before=720h
```

The gateway polls the certificate file every 30 seconds and reloads it automatically when it changes.